**A new kind of prompt after an update**

Marisol, a project coordinator at a construction firm, opens a chat and asks about a site plan. Claude asks whether it may list what the company's project server holds, then asks again before reading a document. She has never seen these prompts.

In Claude Desktop on 3P, version 20.24353.0 or later, Claude can list and read the resources that a managed MCP server offers beside its tools, such as documents. A managed server is one that an administrator defines in `managedMcpServers`. This works in tasks and chats, and Claude asks the user before each list and each read.

Tasks in the **Skip all approvals** mode, also called bypass permissions mode, are the exception. There Claude lists and reads resources without asking, unless the server's `toolPolicy` (its per-tool approval settings) sets `"*"` to `"ask"`.